After removing `ANTHROPIC_API_KEY` from a deployment, you need evidence that Workload Identity Federation, which authenticates to the Claude API with short-lived tokens, has taken over. Successful requests alone do not settle it, because a leftover key overrides federation silently. Two checks reveal the winning credential source. One is reading the Anthropic SDK's debug logs. The other is a CLI command executed within the workload itself, which names the winner in the credential precedence chain:

```bash
ant auth status
```